The first lines to rewrite in a Python port from the Claude Agent SDK to Claude Managed Agents (beta) are at the top of the file. An SDK program with a custom tool imports four names:

```python
from claude_agent_sdk import (
    ClaudeAgentOptions,
    ClaudeSDKClient,
    create_sdk_mcp_server,
    tool,
)
```

The Managed Agents version needs none of them. It creates agents, environments, and sessions through `client.beta.agents`, `client.beta.environments`, and `client.beta.sessions`, where `client = Anthropic()` and the class comes from `from anthropic import Anthropic`.